`toolRunner()`, called as `client.beta.messages.toolRunner()`, runs tools for Claude's Messages API from the Anthropic TypeScript SDK. It is a beta method. The chosen model generates inputs for a tool, the runner passes them into the right tool, and the tool's result goes back to the model. Your code supplies the tools and the request parameters:

```typescript
import { betaZodTool } from "@anthropic-ai/sdk/helpers/beta/zod";
import { z } from "zod";

const client = new Anthropic();

const stockTool = betaZodTool({
  name: "check_stock",
  inputSchema: z.object({ item: z.string() }),
  description: "Report how many units of an item are in stock",
  run: (input) => `There are 12 units of ${input.item} in stock`
});

const finalMessage = await client.beta.messages.toolRunner({
  model: "claude-opus-5-6",
  max_tokens: 1000,
  messages: [{ role: "user", content: "How many desk lamps are in stock?" }],
  tools: [stockTool]
});
```